**How to gather the user's company context with the Common Room plugin**

The my-company-context.md reference in the Common Room plugin, a partner-built plugin in Anthropic's knowledge-work-plugins repository, gives Claude five numbered steps for learning about the company the user works for. They run in this order.

**Step 1: Fetch the `Me` object.** This Common Room object includes the user's company name and title.

**Step 2: Look the company up in Common Room.** Treat the user's company as an Organization and retrieve its firmographics (descriptive data about the business), its industry and its description.

**Step 3: Search the web if needed.** This step is conditional and applies when Common Room's data on the company is sparse or looks stale. The targets are the company's customer case studies, product pages and marketing materials. According to the reference, these fill gaps with fresh positioning context that Common Room firmographics alone don't capture.

**Step 4: Check the session.** The user may already have described their product, their ideal customer profile (ICP) or their value proposition earlier in the current conversation.

**Step 5: Ask once.** A direct question is for the case where company context isn't available from the `Me` object, the Common Room lookup, the web search or the session. It is asked once per session, in these words:

"To tailor my recommendations, can you briefly describe what your company does and who your ideal customers are?"